Linking a cloud account in the Verification Portal, part of managing Claude Platform, has three stages. First you identify the account, which can be an AWS account, a Google Cloud project, or an Azure subscription. Next you grant verification access by running the setup that the portal shows. The last stage is verifying. Until verification succeeds, the attempt is stored only in your browser.